**Q: Reviewing a teammate's pull request. Their env-var vault credential has the block below. Good practice? And is it enough for calls to Notion to go through?**

```python
"networking": {
    "type": "limited",
    "allowed_hosts": ["api.notion.com"],
},
```

It's the strongly recommended form, but it isn't sufficient alone. On an `environment_variable` credential in a Claude Managed Agents vault (beta), `networking` sets which outbound hosts the real secret can be substituted for. With `"type": "limited"` and an `allowed_hosts` list, the key is never shared with unauthorized hosts. `"type": "unrestricted"` is for callers that reach domains you can't enumerate in advance.

The setting decides which requests use the secret, not which requests are permitted. `api.notion.com` must also be allowed at the environment level, through `unrestricted` networking or an `allowed_hosts` entry there. A secret-substituted request succeeds only when both levels include the domain.